**Recognizing the right key for the Claude Tag Linear connector**

Before pasting a credential into the Linear connect form in Claude Tag, an admin can look at its first characters to confirm that it is the expected kind of key. The connector, which lets Claude file tickets and post status updates in Linear, uses a Linear personal API key. Such a key begins with `lin_api_`.